`rbac_role_id` is how an entry from the List Connector RBAC Roles endpoint identifies its role; the entry has no field for the role's name. The name is the role's `display_name`, which is read with the separate Get RBAC Role endpoint. Get RBAC Role requires its own scopes. List Connector RBAC Roles is part of the Claude Connectors API, in beta for Claude Enterprise organizations only.